**The wrong playbook keeps getting picked**

Dmitri asks Claude Code to tidy up a database migration, and it follows his team's schema review guide instead of the migration guide. He checks both and finds that each is described as "Helps with database work."

Those guides are skills, markdown files of instructions that Claude Code loads when relevant. Claude decides which are relevant by matching the task against skill descriptions. With vague or overlapping descriptions, Claude may load the wrong skill or miss one that would have helped.

Dmitri has two remedies. He can rewrite the descriptions so that each is specific and distinct from the other. He can also tell Claude exactly which skill to use by invoking it with `/<name>`. If his migration skill is named `migrate`, he types:

```
/migrate
```